Limits and credentials is the reference page that documents credential lifetimes and maximums for MCP tunnels in Claude Enterprise. An MCP tunnel serves MCP servers to Claude by means of routes, each of which maps a name to a server's internal URL. The route count is one case in which a maximum matters: with more than 100 routes, the tunnel client can't connect, and none of its routes work.